**One ARN per role after a Terraform apply**

After a customer applies the Terraform file for a customer-held Amazon S3 bucket under Enterprise Frontier Safeguards (EFS), each of the seven IAM roles has its ARN reported separately. The ingest, read, maintenance and media-erasure roles appear as `IngestRoleArn`, `ReadRoleArn`, `MaintenanceRoleArn` and `MediaErasureRoleArn`. The verifier's ARN is `VerifyRoleArn`, while `TranscriptsRoleArn` and `ReviewRoleArn` cover the last two. Customers should apply only the file offered in the **Connect storage** dialog box, since the published copy exists for reviewing policies.